Calling `Anthropic::BedrockClient.new` after `require "anthropic"` gives Ruby code a client that sends Claude requests to the `bedrock-runtime` endpoint of Amazon Bedrock. Its `messages.create` method takes `model`, `max_tokens` and `messages`, and the text of the first content block is at `message.content.first.text`.

```ruby
require "anthropic"

client = Anthropic::BedrockClient.new

message = client.messages.create(
  model: "global.anthropic.claude-opus-4-6-v1",
  max_tokens: 256,
  messages: [{role: "user", content: "Write a haiku about rain."}]
)

puts message.content.first.text
```

Because Claude Opus 4.6 is numbered 4.6 or lower, run this on the last major version of the Anthropic Ruby SDK before API version `2026-10-21`. Such models lack support for that version on Bedrock, and requests that send it can fail with a 400 error.